A plant may use systems other than Microsoft 365, Oracle NetSuite, Infor M3 and Autodesk Fusion, the four connectors that the Claude for Manufacturing plugin supports. Each other system mentioned in Step 1 of setup is reviewed in a single table headed *System · What exists · Route · Next step*, built by following `reference/connector-options.md`. This review happens one time, once the gaps list has been delivered, and it is Step 12 (Connector options) of the `onboarding` skill.